List code artifacts is the Claude Compliance API endpoint that returns code artifacts, whose IDs have the prefix `cart_`. An artifact that Claude creates in a Claude Enterprise chat on claude.ai can be of this kind, and in that case it is not in the `artifacts` array of any message from Get chat messages. The endpoint has one limitation to keep in mind: it does not identify the chat that each code artifact came from.